A developer checking which PDF libraries carry BSD terms will find three in the "License Information" list of REFERENCE.md, the advanced reference for the PDF skill in the research-agent demo of anthropics/claude-agent-sdk-demos. Two are listed under the BSD License alone, namely pypdf and reportlab. The third is listed under the Apache/BSD License, and that library is pypdfium2.